**Q: Texas teacher here. Will a math plan from `k12-lesson-differentiation` be full of Common Core codes?**

It shouldn't be. The skill's math reference, in Anthropic's k12-teacher-skills repository, says: "A Texas teacher's plan should not contain CCSS codes in prominent positions." The rule applies when a Common Core (CCSS) standard stands in as a proxy prerequisite for a non-CCSS framework such as TEKS. Claude is then told to keep CCSS codes out of the main teacher plan body and use plain-language concept descriptions instead. The code moves to a single footnote at the bottom of the plan, worded like this: "* Prerequisite grounding uses CCSS [code] as the closest aligned standard for TEKS [teacher's code]."